**Q: Claude Code requests have an `anthropic-version` header, and some also have `anthropic_version` in the body. Same value? Can my gateway copy one into the other?**

They hold different values, so don't copy one into the other. The `anthropic-version` request header carries the API version, currently `2023-06-01`. The `anthropic_version` body field, spelled with an underscore, appears on Claude Code requests in the Amazon Bedrock format and in Google Cloud's Agent Platform format (formerly Vertex AI). Its value is the provider dialect string, not the header's value. Writing `2023-06-01` into the body field because the header says so would replace the provider's string with the wrong value.